16,384 bytes is the total allowed for all header names and values that the Claude API sends to one OpenTelemetry collector, spread over no more than 20 headers. Individually, names stop at 128 characters and values at 4,096 characters of printable ASCII without a leading or trailing space. A pair like `X-Team` and `x-team` is not permitted, because the names differ only in case. These limits apply to the `headers` parameter of a beta telemetry destination.